Totaling connector tool calls across a date range follows two rules in the Claude API's beta Get Connector Usage endpoint (`GET /v1/organizations/analytics/connectors`; Claude Enterprise plan, `read:analytics` scope): add the daily values, and report null for a window reaching back before 2026-05-29 instead of a partial sum. Requesting rollup mode with `starting_date`/`ending_date` has the server enforce both. Days before that date, and organizations without the read/write split enabled, yield null rather than 0. The fields affected are `read_call_count`, `write_call_count` and `unclassified_call_count`.